Fatima, a data engineer, needs to know which identity Claude used when Google Cloud refused it in a new channel. She has searched her project's logs twice and found nothing from Claude at all.

An empty search is normal here. Her team connected a Google Cloud identity through Claude Tag's federated agent access, and the agent's subject, the identifier that her IAM grant or attribute condition can list, appears in the Cloud Audit Logs entry for the sign-in. Google keeps those logs off by default.

To see the subject, Fatima turns on Data Access audit logs for two APIs: the Security Token Service API and the API that Claude calls. She then has Claude send the request again and reads the new entry. Before adding the subject to a rule, she checks that it starts with her **Subject prefix**. If it still doesn't turn up, she contacts Anthropic.